**Could variables from my laptop's shell end up inside the self-hosted Claude Managed Agents server when I restart it with Compose to change the server API key?**

Three of them can. Docker Compose passes `ANTHROPIC_BASE_URL`, `ANTHROPIC_API_KEY` and `ANTHROPIC_AUTH_TOKEN` from your terminal to the server, which then uses them for model calls. Clear them in the terminal where you run Compose commands:

```bash
unset ANTHROPIC_BASE_URL ANTHROPIC_API_KEY ANTHROPIC_AUTH_TOKEN
```

Two variables may need setting in that same terminal. If your stack has a custom project name, export it as `COMPOSE_PROJECT_NAME`. If it uses extra Compose files, list every file in `COMPOSE_FILE`, including `docker-compose.yml` and any `docker-compose.override.yml`. For example:

```bash
export COMPOSE_FILE=docker-compose.yml:docker-compose.egress.yml
```